After a power cut took a community theater's ticketing server offline for an afternoon, its volunteer developer waited for the missed agent notifications to trickle in. None came, and no error report said anything was missing.

Claude Managed Agents webhooks, the HTTPS POSTs that Anthropic sends when a session or another resource changes state, are not a durable log. Each event gets up to three delivery attempts per endpoint, spaced by jittered exponential backoff of 5 to 120 seconds. Once the last attempt fails, the event is dropped. It is not queued for later, and no signal announces the loss.

An outage lasting hours therefore outlives every retry. When the server returns, it should list or fetch the sessions it cares about and update its own records from their current state. The developer should also check the Console, because continuous failure over a sustained period auto-disables an endpoint.